Getting from uncommitted changes to an open pull request takes four actions in the workflow that Anthropic's commit-commands plugin defines. If the repository is on main, Claude first creates a new branch. It then makes a single commit with an appropriate message, pushes the branch to origin, and opens the pull request with this command:

```
gh pr create
```

These instructions, which Claude applies to the repository's current changes, make up the task of the slash command `/commit-push-pr`.